Chats and comments in standalone Claude Design (claude.ai/design) cannot be moved to Claude. When a project or design system moves, they stay behind in the standalone version. They are deleted some time after that version closes on December 14, 2026. For a moved project, they remain readable in the standalone copy until the site closes.